ServiceNow appears in a customer quote in Anthropic's announcement of Claude for Microsoft 365, the add-ins for Excel, PowerPoint, Word and Outlook. The quote uses the short form M365 for Microsoft 365 and reads: “Claude for M365 is being rapidly adopted by ServiceNow. Claude does the work in Excel itself, instead of asking us to move content between tools, driving step change in productivity.” These are the customer's claims.